**First time cleaning a Claude conversation by hand after the "bound to a different conversation" error. What exactly goes and what stays?**

Remove the block the Claude API named, along with every `thinking` and `redacted_thinking` block that comes after it. Deleting only the named one just makes the error move on to the next invalid block. All other blocks stay. Resend, and never restore what you removed. There is one exception: when the history contains `role: "system"` messages or two messages of the same role back to back, the position in the error may not match your array, so strip every thinking block:

```python
message["content"] = [
    b for b in message["content"]
    if b["type"] not in ("thinking", "redacted_thinking")
]
```

Apply that to each message whose content is a list of blocks.